The model router in unified Claude, a beta feature for Enterprise plans that appears as Auto in the model picker, is roughly cost neutral overall, but the effect varies by organization. In Anthropic's testing, total spend across organizations came out about even. Organizations that defaulted to less intelligent models, or tended to select them, tended to pay slightly more.